# Worked Example: "Is Our Dropbox Connected?"

An advisor is using Claude for Financial Advisors, Anthropic's plugin of workflows for Claude Cowork that draw live data from a firm's tools through third-party connectors. The firm keeps its files in Dropbox, which makes Dropbox its document store. The advisor asks two questions, and the plugin's file `partials/connectors/storage-examples.md` guides the answer to each.

**Question 1: "Should we be on Google Drive rather than Dropbox?"**

The file lists Google Drive, Box, Dropbox and Microsoft 365 as examples of where a firm may keep its files, and the plugin ships a connector for every one of the four. Google Drive comes first on the list, but the file states, "The list gives examples, not a preference." Dropbox can be this firm's document store, as can any of the other three.

**Question 2: "Is Dropbox connected right now?"**

Dropbox's place on the list cannot settle this. The list records which stores exist and never which are connected, so the file directs Claude to the only valid test, which is looking for the store's tools in the current session.

| Basis for the answer | Allowed by the file? |
| :--- | :--- |
| Saying "connected" because Dropbox is listed | No |
| Saying "not connected" on the basis of the list | No |
| Looking for Dropbox's tools in this session, then answering | Yes |

The same reasoning applies if the advisor asks about Box, Google Drive or Microsoft 365. For each store, Claude is told to base a report of "connected" or "not connected" on a search for that store's tools, never on the store's appearance among the four examples.